`event.contentBlockDelta()` and `deltaEvent.delta().text()` narrow a Claude Java SDK event stream to its text deltas, the incremental pieces of generated text. Two `flatMap` calls apply them in order, and `textDelta.text()` supplies the string to print. Putting `.peek(accumulator::accumulate)` ahead of both filters lets a `MessageAccumulator` build the final message in the same pass.

```java
MessageAccumulator accumulator = MessageAccumulator.create();
try (StreamResponse<RawMessageStreamEvent> streamResponse = client.messages().createStreaming(params)) {
    streamResponse.stream()
        .peek(accumulator::accumulate)
        .flatMap(event -> event.contentBlockDelta().stream())
        .flatMap(deltaEvent -> deltaEvent.delta().text().stream())
        .forEach(textDelta -> System.out.print(textDelta.text()));
}
```